# Design note: keeping a Claude skill library clean while everyone builds

**Problem.** The Enablement phase of a Claude rollout deliberately produces many skills, the instructions that tell Claude how to do a task. Its targets are at least one relied-upon skill and at least one installed plugin (a package of skills and connectors to tools) per user. Champions, the power users who build for each department, run a workshop in which every attendee creates at least one skill for their actual work. Ideas then spread through a skill of the week, 30-minute weekly office hours and monthly demo days where champions from different departments show their work. Without controls, duplicates and weak skills can accumulate.

**Decision.** Adopt the guided-creation posture, which is the best balance for most teams. Anyone may create skills freely, but promotion to the org level goes through a review.

**Controls.**

- *Namespacing.* Skills are namespaced by department.
- *Champion model.* Each department's champion looks after its skills and plugins.
- *Quarterly curation.* Every quarter, champions promote winners to plugins, archive stale skills and merge duplicates.
- *Skill-audit skill.* Following Anthropic's recommendation, we create a skill whose job is to run standard checks on other skills. It runs ahead of two approvals: org-wide distribution and inclusion in a plugin.

**Path of one skill.** An analyst builds a reconciliation skill at the finance workshop, with no approval needed to create it. The finance champion spots it in the quarterly review and proposes it for the department plugin. The skill-audit skill runs its checks before that inclusion is approved.